**I set `between_tools` on Claude Sonnet 5.5 to get rid of thinking, yet `thinking` blocks keep showing up in responses. Is the setting broken, and can I strip those blocks?**

The setting is working. On the Claude API, Claude Sonnet 5.5 turns thinking off with this value, at `high` effort or lower:

```json
"thinking": {"type": "between_tools"}
```

In that mode the model does no thinking before it responds. It does write short notes between tool calls, called progress updates, and those are delivered as `thinking` blocks that hold summary text. That is what you are seeing.

Do not strip or edit them. When you continue the conversation, send the blocks back unchanged along with the rest of that turn.